Gareth inherited an older Model Context Protocol (MCP) integration that still uses logging and sampling. While updating its error handling, he needs to know which code to expect when a client asks for a log level called "verbose", or when tool results are left out or mixed up.

In MCP 2026-07-28, `InvalidParamsError`, JSON-RPC code `-32602`, covers both features, and both are marked deprecated. For logging, it is returned for an invalid log level. The valid levels are `debug`, `info`, `notice`, `warning`, `error`, `critical`, `alert` and `emergency`, so "verbose" fails. For sampling, it is returned when a tool result is missing or when tool results are mixed with other content.

The `LoggingLevel` type is deprecated as of protocol version 2026-07-28 (SEP-2577) and remains in the specification for at least twelve months. Gareth handles `-32602` in both code paths.